With programmatic tool calling (PTC), an agent on the Claude API hands its tool calls to a script that Claude writes and that runs in the code execution container. The pattern suits two kinds of work. One is a task that needs many tool calls in sequence. The other involves tools whose intermediate results are large and should be filtered before anything enters the context window. Token cost under PTC scales with what the script finally outputs, not with the intermediate results it handled along the way.